**Q: I'm pasting a system prompt into a heredoc for `ant`, and my shell keeps mangling anything with a dollar sign. What am I missing?**

Quote the heredoc delimiter. Writing `<<'YAML'` instead of `<<YAML` disables shell expansion inside the body, so Anthropic's `ant` CLI receives the text as you typed it. The closing line is the bare word `YAML`, with no quotes. This example creates an agent, a beta resource of the Claude API:

```sh
ant beta:agents create <<'YAML'
name: Research Agent
model: claude-opus-5-6
system: |
  You are a research assistant. Cite sources for every claim.
tools:
  - type: agent_toolset_20260401
    default_config: {permission_policy: {type: auto}}
    configs:   # a research agent needs the web; otherwise set both to false
      - {name: web_fetch, enabled: true}
      - {name: web_search, enabled: true}
YAML
```